**Q: Set a 20-second limit on my Claude client in Python, yet a stalled call kept going well past 20 seconds before failing. Is the limit broken?**

Retries are the likely explanation. The Anthropic Python SDK retries timed-out requests according to `max_retries`, which defaults to 2, so a request that times out can be attempted again. The exception for a timeout is `anthropic.APITimeoutError`. To fail on the first timeout, disable retries with `max_retries=0` and catch that exception:

```python
import anthropic

client = anthropic.Anthropic(timeout=20.0, max_retries=0)

try:
    client.messages.create(
        model="claude-opus-5-6",
        max_tokens=1024,
        messages=[{"role": "user", "content": "Hello"}],
    )
except anthropic.APITimeoutError:
    print("The request timed out")
```

Note that `max_retries=0` turns off all automatic retries, including those for connection errors and HTTP 429.